A product manager at a furniture marketplace opens the eval results for a listing categorizer built on Claude, finds that one sofa listing was mislabeled at the cheaper setting, and vetoes the change. The developer counters that twelve listings she spot-checked all passed. Both are reading individual cases, and neither reading can decide a cut to Claude's effort setting.

At lowered effort, failures move between runs, since shallower thinking fails wherever the margin is thin. The sofa may pass tomorrow while a lamp fails. An eval-driven cost-reduction search therefore requires aggregate non-inferiority over multiple runs: the lower effort level's overall score, measured across repeated eval runs, must be no worse than the current configuration's.

The pair should run the full eval several times at both effort levels, compare the aggregate results, and decide from those. Per-case reads never settle an effort cut.